# Decision guide: `.ps1`, `.cmd` or `.exe` for a Windows status line in Claude Desktop on 3P

Claude Desktop on third-party (3P) fills its status line, the line of your organization's text above the message box, from a program you install. On Windows that program is an `.exe` file or a `.ps1`, `.cmd` or `.bat` script under `Program Files` or `Program Files (x86)` on the drive where Windows is installed. Group Policy is the first thing to look at when choosing among them.

| Group Policy on the devices | What to do |
|---|---|
| Turns scripts off | Use a `.cmd` or `.exe` file. |
| Allows only signed scripts | A `.ps1` script needs a signature from a certificate that each device trusts, and the certificate must be in every device's Trusted Publishers store. |

Anyone who chooses `.ps1` should write and test for Windows PowerShell, since Claude Desktop doesn't run the script in PowerShell 7.

The script type also sets the encoding steps. Output has to be UTF-8, or non-ASCII characters such as ■ can turn into "�" or "?". The byte order mark (BOM) rule is opposite for the two kinds of script:

| Script | UTF-8 setup | Save the file as |
|---|---|---|
| `.ps1` | First statement: `[Console]::OutputEncoding = New-Object Text.UTF8Encoding $false` | UTF-8 with BOM |
| `.cmd` or `.bat` | `chcp 65001 >nul` directly after `@echo off` | UTF-8 without BOM |

A wrong choice is quiet. A `.ps1` script that an execution policy blocks ends with code 1, and any exit code other than 0 hides the status line with no error for the user. Printing nothing or running longer than 10 seconds has the same result. Once a run succeeds, the line returns.